Rafael has an open pull request for a billing report, two local commits that he hasn't pushed, and some unsaved-to-git edits on top. Claude left those edits uncommitted, and he wonders whether they were reviewed and whether his local commits will stay local.

He saw `/ship didn't commit your uncommitted work` from Claude Code's `/ship` command, which reviews a change and then keeps Claude working on the pull request. That ongoing work is called a watch, and the answer turns on it:

- If no watch can start, the review covers the uncommitted work.
- Otherwise, a review doesn't cover it, and unpushed commits can go up with Claude's next push.

So with a watch running, Rafael treats his edits as unreviewed and expects that the two commits may be pushed. If the message gives a `git push` line, he commits the edits himself and runs that line.